Lowering the effort level is the way to make Claude Sonnet 5.5 think less. Effort is the main control for the amount of thinking this model does, so a step down, for example from `high` to `medium`, is the adjustment to make. A system prompt instruction asking the model to think less is a poor substitute, because it doesn't reliably reduce thinking.